**Why one afternoon cost more than a month of chatting**

Kofi, a junior developer at a fintech startup on Claude Enterprise, chatted with Claude daily for weeks without thinking about limits. After a single long debugging session in Claude Code, he suspects he has used up a big share of his allowance.

Claude Enterprise measures usage in tokens, and not all work consumes them at the same rate. Long prompts and long conversations use more tokens than short ones. Claude Code and Claude Cowork sessions are significantly more token-intensive than chat, and one long coding session can use many more tokens than a typical chat session. A Claude Code session carries system prompts, file context, tool calls, and multi-turn reasoning.

Kofi doesn't need to ask an admin where he stands. He can check his own consumption under Settings → Usage.